**Subdomain coverage in Managed Agents web tool filters**

*Q: I allow-listed `www.example.com` for `web_fetch` on my Claude Managed Agents agent, and fetching `example.com` comes back `url_not_allowed`. Aren't those the same site?*

Not to the filter. An entry in `allowed_domains` or `blocked_domains` matches that host and everything beneath it, never its parent or its siblings. `www.` gets no special treatment: it is an ordinary subdomain, so `www.example.com` does not reach up to `example.com`.

List the bare domain and both forms are covered. The same logic holds elsewhere. An entry of `example.com` covers `docs.example.com`, while an entry of `docs.example.com` covers neither `example.com` nor `api.example.com`. This applies to `web_search` as well as `web_fetch`, and to block-lists as well as allow-lists.